While copying wallet addresses from a chat thread into a list, a DAO contributor named Tomás cut off the last few characters of one address. He only notices something is wrong when he reviews the list before sending it to Tres Finance, and he asks whether he can upload now and repair the row later.

Under the tres-wallets-upload skill, which belongs to the TRES Finance plugin for Claude Code, he cannot. The skill validates wallets and shows a preview before anything is created. It tells Claude to mark a wallet whose address format is invalid as an error in that preview, and the user must fix or remove the row before upload.

Tomás has two ways forward. He can supply the complete address so the row is fixed, or he can remove the row from the batch and upload the remaining wallets.